**The Agent Sandbox add-on's API change on GKE**

The Agent Sandbox add-on supplies the Agent Sandbox controller that self-hosted Claude Managed Agents requires on Google Kubernetes Engine (GKE). Its `v1alpha1` API gives way to `v1beta1` through GKE's automatic upgrades, and your sandboxes have to follow. A migration is due in either of two cases: the cluster still uses `v1alpha1`, or at least one install of the sandbox chart (`cma-sandboxes`) does.